**Q: I've used Bedrock for years and noticed the tutorial's answer key is laid out for 1P API requests. I assume its solutions don't apply to the Bedrock Edition?**

They do apply. The Bedrock Edition of Anthropic's Prompt Engineering Interactive Tutorial, in the anthropics/courses GitHub repository, links to an answer key kept in a Google Sheets spreadsheet. Its README addresses this point directly: "While this answer key is structured for 1P API requests, the solutions are the same." So the spreadsheet is organized around 1P (first-party) API requests rather than Bedrock, but you can still check your work in the Bedrock Edition against the solutions it gives.